**Controls for running Claude agents at scale**

Running AI agents such as Claude safely at enterprise scale calls for governance, and one platform addresses it with rate limiting, full recipe lifecycle management, and role-based controls over verified user access. The platform is Workato's. Anthropic's customer story describes these features as existing parts of the product, in contrast to the roadmap items that Workato was still planning at the time.